The optional `input_examples` field lets a Claude API tool definition carry concrete, valid inputs that show Claude how to use the tool. It helps most with complex tools: those with nested objects, optional parameters or format-sensitive inputs. The examples are included in the prompt next to the tool schema, so they aren't free. An example made of a few flat values adds about 100 input tokens, and one containing nested objects adds about 200. Three flat examples therefore add roughly 300 input tokens.